Mariana runs IT for a logistics company on Claude Enterprise. The monthly bill looks reasonable in total, but her finance partner asks whether everyone uses Claude about equally or whether a handful of heavy users account for most of it. She has been guessing from hallway conversations.

Two places in her Claude Enterprise account answer this. The Analytics dashboard shows spend concentration, which tells her how spend is distributed across members. The Usage page, found in Organization settings, lists each member's month-to-date spend next to that member's spend limit status. Read together, they show whether spend is even across the organization or carried by a smaller number of members, and they identify who those members are. Mariana needs the Owner or Primary Owner role to access all analytics, and the organization is on usage-based billing.